The Message Batches API lets Claude Sonnet 4.6 produce up to 300K output tokens, a beta capability that needs the beta header `output-300k-2026-03-24`. On the synchronous Messages API the same model stops at 128K output tokens. Other models that support the header on the Message Batches API are Claude Opus 5.5, Claude Opus 5, Claude Sonnet 5.5, Claude Sonnet 5, Claude Haiku 5.5, Claude Opus 4.8, Claude Opus 4.7 and Claude Opus 4.6.